No company has a reserved seat in the governance of the Model Context Protocol (MCP). When someone takes part in MCP's technical governance process, the membership is tied to that individual and not to their employer. What the project expects of all its maintainers is a strong bias towards the design philosophy of MCP.